A skeptical quality assurance lead assumes that merging more changes means rolling more of them back. Her colleagues want to add AI review to their workflow, and she asks whether anyone has published numbers on volume and reverts together.

Anthropic gave figures from its own Claude Code team in the November 23, 2026 announcement of Claude Ship, its product for reviewing, fixing, and approving pull requests. From June to September, Anthropic reported, merged pull requests on that team more than doubled, while the share that was reverted fell by more than 40%.

Two qualifiers belong with those numbers. They are Anthropic's own report about a single internal team, and Anthropic noted that on that team Claude's review is one layer of a broader process. The drop refers to the share of merged pull requests reverted, not to a raw count.